**What a dream reads from**

Memory stores and sets of sessions are the two kinds of material that a dream, the asynchronous memory-reorganizing job in the Claude API's beta Dreams API, can read. A set of sessions is represented by `BetaDreamSessionsInput`, while a memory store is represented by `BetaDreamMemoryStoreInput`. Either one counts as an input, and the union of the two is named `BetaDreamInput`.